Interleaved thinking is the Claude Platform term for Claude thinking again after each tool result. It happens within one assistant turn, because the several Claude API requests of a tool loop answering a single user question together count as one turn. In an inventory example on `claude-opus-5-6` with adaptive thinking, three requests make up the turn, and fresh thinking follows both the product record and the supplier record.